**Q: If I invite a friend to my Claude artifact by email, is the invite locked to that friend?**

It's limited to one person, but not necessarily the one you addressed. Email invitations, in beta on Pro, Max, Ultra, Team and Enterprise plans, differ from "Anyone with the link" in that each invitation can be accepted by only one person. However, anyone holding the link in the invitation email can accept it with their own Claude account, so if your friend forwards the email, the recipient could accept instead. One setup narrows this: when your organization only allows invitations within its parent organization, only people in that parent organization can accept.